**Mount the token, then tell setup where it is**

Using a Vault-issued OIDC token for MCP tunnel setup takes two Helm changes, and SPIFFE or a cloud-SDK sidecar works the same way. (Claude Platform offers MCP tunnels as a research preview.) First, make the token available with `setup.extraVolumes` and `setup.extraVolumeMounts`. Second, redirect the setup component from its default, a projected Kubernetes ServiceAccount token, to the mounted file. The chart exposes that location as `ANTHROPIC_IDENTITY_TOKEN_FILE`, taking it from the value you set in `api.wif.tokenFile`.